Tighter control over an agent's memory, context, and file system was what Outtake gained when its Recon Agent cyber investigator moved from a Claude Code prototype to production. The team did not have to reinvent the agent loop or session handling, and it lost no velocity because its Claude Code skills and patterns came along. Engineering lead Jack Hayford said the team wanted lower-level primitives but did not want to build them. As Anthropic reported on July 22, 2026, the tool that met this need was the Claude Agent SDK.